A contract-review tool keeps each uploaded agreement in the conversation by attaching it to Claude's side of the history, as though Claude had produced the file. After the developer sets the `anthropic-version` header to `2026-10-21`, those Messages API requests fail with a 400 error.

Claude API version `2026-10-21` rejects any request that has a `document` block sitting directly in an `assistant` message. The fix is to move the agreement into a `user` message, which is where documents are now sent. The rule also holds for token counting and for requests in a Message Batch created with `2026-10-21`.

Nested documents are treated differently. When a document is inside another block, for example a web fetch tool result that Claude returned earlier, the API still accepts it. The developer can leave those results in the history and relocate only the top-level `document` blocks.